`error.details.error_code` is the location in the response body where the Claude API's beta Get Spend Limit endpoint (`GET /v1/organizations/spend_limits/{spend_limit_id}`) puts its endpoint-specific error code. The path leads from the `error` object into `details` and then to `error_code`. For example, `spend_limits_admin_api_writes_not_enabled`, which is returned with HTTP status 403, appears as the value of this field.